A developer who builds an internal catalog of API features for his company's engineers is filling in data handling columns. He reaches the feature that lets a cheaper model ask a stronger model for a plan, sees that it qualifies for zero data retention, and is about to tick the HIPAA column too.

The feature is the advisor tool, in beta on Claude Platform, where a faster executor model consults a higher-intelligence advisor model mid-generation. Its two data handling statuses differ. For zero data retention, the advisor tool is eligible, with restrictions that apply to Covered Models such as Claude Opus 5.6. For HIPAA, the advisor tool is not eligible. The first status does not imply the second.

His catalog entry should record the two separately: zero data retention eligible, subject to Covered Model restrictions, and HIPAA not eligible. Both describe `/v1/messages` used with the `advisor` tool.